**Questions and answers: when a Managed Agents session reaches its budget**

*How does a client learn that a Claude Managed Agents session has spent its budget?*

A session's `budget` is its spend cap. On reaching the cap, the session pauses, and its event stream emits `session.status_idle` with `stop_reason.type` equal to `budget_reached`. This is one of four possible stop reasons on that event; the others are `end_turn`, `retries_exhausted` and `requires_action`.

*Has the session ended at that point?*

No. The state is a pause and is not terminal, which sets it apart from `retries_exhausted`, a terminal failure.

*Will a new `user.message` wake it up?*

It will not, and neither will any other event. Only a budget update resumes the session: change the `budget`, which usually means raising it, or remove it. The amount is expressed in cents, so "500" is $5. A client that wants to spend no more can treat the session as done.

*Where is the final cost reported?*

Look at the event directly before the idle one. A `session.usage` event carrying the final cost immediately precedes the `budget_reached` idle, so a client that keeps the most recent `session.usage` event has the figure in hand when the pause arrives.

*Should the stream loop exit on `budget_reached`?*

By default, yes. The general rule is to leave the loop on `session.status_terminated`, or on any `session.status_idle` whose stop reason is something other than `requires_action`, and `budget_reached` falls under that rule. Stay in the loop only when you intend to change or remove the budget, since nothing else will move the session forward.